**Which identity providers work with the Claude apps gateway, and what ends up stored on a developer's laptop?**

The Claude apps gateway acts as an OpenID Connect (OIDC) relying party, which means it depends on your identity provider to verify who a developer is. Anthropic names Google Workspace, Microsoft Entra ID and Okta as supported, along with any standards-compliant OIDC provider. Once a Claude Code developer authenticates, the gateway issues a short-lived session. As a result, no long-lived secrets sit on developer machines; the upstream credential used for inference is held by the gateway.